More money for one campaign means less for another, and Claude is told to name the campaign that loses out, since the total is assumed fixed until the operator says it is not. Any such shift needs a measured difference in return behind it and is phrased as an expectation. These budget rules for the merchant agent in Claude Commerce Agents come from its `marketing-campaigns` skill.